Priya runs platform operations at a logistics firm, and a nightly invoicing job runs under its own machine identity. That identity now has to work inside the finance team's workspace, and she wants to grant the access from a script.

The Claude API has a beta organization method for this, Add Workspace To Service Account. It adds a service account to a workspace with a `workspace_role` that she chooses. The request is a POST:

```
POST /v1/organizations/service_accounts/{service_account_id}/workspaces
```

She puts the ID of the invoicing job's service account in the `service_account_id` path parameter, then sends the target `workspace_id` and the `workspace_role` in the JSON body. The call needs an OAuth access token with the `org:admin` scope, and it does not accept Admin API keys.